An IT lead at an engineering firm has heard that staff at other companies ask Claude questions and hand it file work in a single conversation. His own colleagues don't see anything like that, and he isn't sure which setting to look for.

What he has heard about is the new unified Claude experience, which combines chat and Cowork. It is available on Enterprise plans, and in admin settings its name is "Chat and Cowork unified". In existing organizations it is off by default, which explains why nobody at his firm has it. It turns on by default on November 16, 2026, if no admin has turned it on or off and both Chat and Cloud code execution and file creation are on.

Three configurations rule it out for now: zero data retention (ZDR), the HIPAA-ready configuration, and customer-managed encryption keys (CMEK).